# Decision Guide: Matching a Data Task to an Elastic Cloud Serverless Tool Name

The Claude marketplace listing for the Elastic Cloud Serverless plugin says that users can run ES|QL queries, explore indices, investigate logs, manage cases, create visualizations and orchestrate workflows, "all powered by Kibana's MCP Server." The listing gives tools by name only, so the pairings below follow the wording of each name.

**If the task involves an ES|QL query,** two tools carry `esql` in their names. `platform_core_generate_esql` has the verb `generate`, and `platform_core_execute_esql` has the verb `execute`.

**If the task is exploring indices,** three names apply: `platform_core_list_indices`, `platform_core_index_explorer` and `platform_core_get_index_mapping`.

**If the task is finding data,** the plugin has `platform_core_search`. The name that refers to one document and its ID is `platform_core_get_document_by_id`.

**If the question concerns inference endpoints or product documentation,** the matching names are `platform_core_list_inference_endpoints` and `platform_core_product_documentation`.

**If the task is investigating logs, managing cases or creating visualizations,** the listing describes these as supported activities, but no tool name in its list contains the word log, case or visualization, and it does not say which tools handle them.

**If the task is orchestrating a workflow,** the relevant names appear under both of the plugin's prefixes, for example `platform_core_execute_workflow` and `platform_workflows_get_workflow`.

Every ES|QL, index, search and document tool named here begins with the `platform_core_` prefix.